**Q: Which personal tools can Claude Tag reach in Slack, and can coworkers borrow them?**

Anthropic's September 24, 2026 changelog entry names three examples of a user's own connectors that Claude Tag (beta) can use for that user's request in a Slack channel: their calendar, their drive, and their accounts in the CRM. A connector is the link between Claude and one of those tools. Coworkers cannot borrow them. Anthropic's wording is "Nobody else can use them," so a teammate in the same Slack channel cannot have Claude Tag draw on your calendar, drive, or CRM accounts for a request of theirs.